Before an assembled trial protocol is finalized in the clinical-trial-protocol skill from the anthropics/healthcare repository, several questions need a yes. Do the three section files exist, and can they be read? Was `protocol_complete.md` created? Are all 12 section headers there, with nothing truncated or missing? Was the metadata updated correctly, and does the final summary show all information? These questions, along with checks on size and line count, make up the quality checklist of Step 5, the concatenation step.